Two needs come up whenever a Claude agent's work stretches over several sessions: seeing what earlier sessions did, and having saved points to go back to. One tool covers both, and that tool is git, with its log and its restorable checkpoints. Tracking multi-session state this way is a particular strength of Claude's latest models, such as Claude 4.6 and later. A developer can take advantage of it by telling Claude, at the start of a new context window, to read the git logs together with `progress.txt` (freeform notes) and `tests.json` (test status).